# Decision guide: your Docker Compose host is stuck between two MCP tunnel connect tokens

This guide is for a Claude Enterprise MCP tunnel on Docker Compose. You stored a new connect token (the credential the tunnel client reads at startup) in `data/connect-token` and started a second tunnel client. The authentication check then printed `at capacity`, or printed nothing twice.

**Is traffic still being served?** Yes. The old tunnel client goes on serving. The file on disk has already changed, though, and that client will read it if it restarts.

**What happens first, whatever the cause?** Return to the shell where `$NEW` holds the second client's container ID. Find the cause with `docker logs "$NEW"`, and follow it with `docker rm -f "$NEW"`.

**Can you correct the cause right now?**

| Answer | Next move |
|---|---|
| Yes | Correct it, then start again at **Store the new token**. |
| No | Write the old token back to `data/connect-token` with the command from **Store the new token**. Correct the cause later, then start again at that step. |

For `at capacity`, the correction is described under "The tunnel is at capacity".

**Should the Owner revoke the old token yet?** No. This host still relies on the old token, and an install disconnects when its token is revoked. Revocation waits until no install of the tunnel stack uses that token, and your secrets manager should keep the old value until then.